Reading a report on his team's outreach, a sales director notices a dozen deals that all appeared after his reps contacted the accounts. Several show no dollar value. He wants to know whether the timing proves anything.

The roi-attribution skill of the partner-built Common Room plugin gives Claude two checks for this. First, opportunities whose amount is $0 or blank are reported separately from the rest. Second, Claude compares the created timestamps. When several opportunities were created in the same second, the skill reads that as a bulk import or a migration. For those records, the fact that they were "created after the action" counts only as weak evidence. Both $0 amounts and bulk-created opportunities are also listed in the coverage note that accompanies the results.